A credit analyst at a regional lender has been asked to review a publicly traded supplier. She needs its assets and debts, its revenue and profit, its cash movements, and a breakdown by business segment, along with some summary ratios.

The Financial Datasets plugin from the Claude marketplace lists financial statements and metrics among the data it gives Claude, and it includes six tools for them:

```
get_balance_sheet
get_income_statement
get_cash_flow_statement
get_segmented_financials
get_financial_metrics
get_financial_metrics_snapshot
```

The first three are named for the three core statements she needs, `get_segmented_financials` is named for segment figures, and the last two for metrics. The plugin's listing says its data covers 27,000+ active and delisted U.S. tickers. She adds it through "Add to Claude" on claude.com/marketplace/plugins/financial-datasets.